**Is Claude's Messages API limited to certain models? And does it qualify for zero data retention or HIPAA?**

There's no model limit: every Claude model is available through the Messages API, which is Anthropic's interface for prompting a model directly.

On data handling, the Messages API has two eligibilities:

* **Zero data retention:** It's eligible, with one condition. Restrictions apply to the models that Anthropic designates as Covered Models.
* **HIPAA readiness:** It's eligible.

The endpoint that these statuses apply to is `/v1/messages`, and the zero data retention entry describes standard API calls that generate Claude responses. Note that availability on a model and unrestricted zero data retention eligibility are separate questions: the API works with all models, while Covered Models carry the restrictions.